Nadia maintains a payments service and wants Claude Code to look over a refactor before it touches any file. Halfway through the afternoon she wants the opposite: edits approved without a prompt for each diff. She had been restarting the session and hunting through settings each time.

Claude Code changes this with one key combination. Shift + Tab cycles the permission mode, which governs what Claude may do without asking, in this order:

`auto → manual → acceptEdits → plan`

Plan mode is read-only, so Nadia presses Shift + Tab until she reaches it for the review. Later she cycles to `acceptEdits`, which auto-approves file edits while shell commands still prompt. A fifth mode, `bypassPermissions`, joins the cycle only when that mode is enabled. Shortcuts vary slightly by terminal and IDE, and `?` lists the ones for her environment.